An analyst preparing a briefing on AI coding models needs one concrete number showing how much a recent model improved on hard, realistic programming work, and she needs to state its limits correctly.

Cognition's Frontier Code benchmark supplies a figure. Cognition, the maker of the AI software engineer Devin, built Frontier Code because existing benchmarks kept rewarding code that passed tests but wouldn't survive a real codebase. According to a claude.com article dated July 10, 2026, the prior Opus model scored around 10% on the benchmark's hardest subset, and Claude Fable 5 scored about 30%.

Her briefing should keep three conditions attached. Both figures are approximate, they cover the hardest subset of Frontier Code, and they come from Cognition's own benchmark. The article adds that Cognition's internal use of Claude Fable 5 agreed with the numbers.